Choosing **Never** as the expiration of a Claude Developer API key creates a key with no end date. It is intended for a key that you keep in a secrets manager and rotate yourself. The choice is made when you create the key in the Claude Console and can't be altered afterward. In an organization that has a maximum expiration policy, the Console doesn't offer **Never**, which leaves presets and custom dates up to the policy's maximum.